A community radio station drafts its program blurbs with Claude. The scheduling tool is written in Python, while a small status script can only run `curl`, and both need up-to-date details about the model in use.

Both can call the Claude Models API, which reports each model's ID, display name, token limits and supported features. The Python SDK has one method for a single model and another for all of them:

```python
m = client.models.retrieve("claude-opus-4-8")
ids = [m.id for m in client.models.list()]
```

The TypeScript SDK uses the same method names. The status script reaches the API over raw HTTP under `https://api.anthropic.com/v1/models/`:

```bash
curl https://api.anthropic.com/v1/models/claude-opus-4-8 \
  -H "x-api-key: $ANTHROPIC_API_KEY" \
  -H "anthropic-version: 2026-10-21"
```

For Claude Opus 4.8, the JSON response holds `id`, `display_name`, `max_input_tokens` (the context window), `max_tokens` (the output limit) and `capabilities`.